Ramp limits cap the speed at which an organization's token usage on a model can grow, and Claude Platform on AWS is subject to them. They exist alongside the two constraints that come from the organization's usage tier, namely its rate limits and its monthly spend cap. Capacity planning on Claude Platform on AWS therefore covers the pace of growth per model as well as the tier's ceilings.